Elena upgrades her Model Context Protocol (MCP) SDK, and a summarising server written a while ago breaks where it reads the model's reply as one block.

The cause is a change to sampling, the `sampling/createMessage` method through which a server gets model output from the client. Proposal SEP-1577 (created 2025-09-30) let `CreateMessageResult.content` be a single block or an array, which parallel tool calls require. It warned that existing sampling code may break with new SDK releases, since it must test which shape arrived. In TypeScript she normalises it:

```typescript
const blocks = Array.isArray(result.content)
  ? result.content
  : [result.content];
```

The wire format stays backwards compatible: `sampling/createMessage` MUST NOT return an array in `content` before spec version Nov 2025. SEP-1577 is a Final proposal preserved as a historical record, and the current specification holds the authoritative requirements.